**Q: Setting required approvals to 0 sounds backwards. Why does pr-review-crew's enforce mode ask for that?**

GitHub's required approval count is a single number for every pull request on the branch, and no workflow can change it per pull request. The pull request review crew in anthropics/claude-quickstarts needs a number that varies, so in enforce mode GitHub's count goes to 0 and the crew's check, `review-crew / people`, does the counting:

- no approvals for a low risk change with no finding that a test proved
- one approval for medium risk, or for any proven finding
- two approvals for high risk

A team that wants a person to look at every change should keep GitHub's count at 1 instead of 0.